`arn:aws:iam::915198916910:role/anthropic-cmek-client-us` is Anthropic's IAM role for Claude customer-managed encryption keys (CMEK) with AWS KMS. The key policy names it as the principal to give Anthropic access to the key:

```json
"Principal": {
  "AWS": "arn:aws:iam::915198916910:role/anthropic-cmek-client-us"
}
```

Use only the role ARN that Anthropic publishes in its documentation. An ARN sent by email or chat should never go into the key policy.